**Q: If someone's in two Claude Enterprise groups, the stricter one wins, right?**

No, it works the other way. When a Claude Enterprise member belongs to more than one group, their permissions are the union of the roles attached to all of those groups. If any one group grants a capability, the member has it. A narrower group cannot remove what a broader group grants. Suppose one group's role turns on Claude Code and a second group's role leaves it off: a member of both has Claude Code. To restrict someone, keep them out of the group that grants the permission, and give them a group with its own role.